**Porting an old harness that logs `duration`, `num_tools` and `tokens_in`. Will the Claude eval viewer figure out what those are?**

No. The full viewer in the `/claude-api build-eval` tooling reads performance keys on `results.jsonl` rows by exact name. To fill its default perf columns, rename your fields to `latency_s`, `tool_calls`, `web_searches` and a `usage` object with four token counts:

```json
{
  "latency_s": 3.1,
  "tool_calls": 2,
  "web_searches": 0,
  "usage": {
    "input_tokens": 1800,
    "output_tokens": 240,
    "cache_read_input_tokens": 0,
    "cache_creation_input_tokens": 0
  }
}
```

If some of these weren't tracked, or your flow's useful per-case fields are different ones, declare your own in a `perf_fields` list in `.claude/hillclimb/<flow>/_state.json` so the table doesn't show zeros.